Clear Street, a Claude marketplace plugin for stock and options research, lists seven tools concerned with instrument financials and events. They are `get_instrument_fundamentals`, `get_instrument_balance_sheets`, `get_instrument_income_statements`, `get_instrument_cash_flow_statements`, `get_instrument_analyst_reporting`, `get_instrument_events` and `get_all_instrument_events`. Each of these names appears in the tool list on the Clear Street page.